Suppose a `messages create` call built from several flags returns something surprising, and the developer wants to inspect the request body that the `ant` CLI assembled for the Claude API. The complete exchange, request and response with their headers and bodies, becomes visible through one global flag that every `ant` command accepts. API keys come out redacted. That flag is `--debug`.

```bash
ant --debug messages create \
  --model claude-opus-5-6 \
  --max-tokens 1024 \
  --message '{role: user, content: [{type: text, text: "Name three rivers."}]}'
```